**First time streaming here! How do I get words on the terminal right away, plus a footer saying which model finished and why?**

Two event types do the printing. In a Python stream using server-side fallback (the Claude API beta, header `server-side-fallback-2026-07-01`, that retries refusals on another model), text arrives in `content_block_delta` events and the stop reason in `message_delta`:

```python
model = None
for event in stream:
    match event.type:
        case "message_start":
            model = event.message.model
        case "content_block_start":
            block = event.content_block
            if block.type == "fallback":
                model = block.to.model
        case "content_block_delta":
            delta = event.delta
            if delta.type == "text_delta":
                print(delta.text, end="", flush=True)
        case "message_delta":
            print(f"\n{model} {event.delta.stop_reason}")
```

The first two cases keep `model` current for the footer. A footer showing `refusal` means no model answered, so discard that text.